**PHPDoc type definitions and the Anthropic PHP SDK's version numbers**

PHPDoc type definitions are type information that has no role at runtime. The Anthropic PHP SDK package, `anthropic-ai/sdk`, follows SemVer (semantic versioning) conventions, and within those conventions it gives these definitions a specific treatment: an improvement to them counts as a non-breaking change. A release that only improves PHPDoc types is therefore not regarded as breaking.